Three attempts is the most that a Claude API request gets from the Anthropic C# SDK under default settings: the original call plus up to two more. A 429 Too Many Requests response leads to another try, as does a 408 Request Timeout, a 409 Conflict or a 5xx server error. Timeouts and connection errors are treated the same way. This is the C# SDK's default retry behavior.